A data engineer pre-approved his everyday git commands with stars in the middle, and Claude Code now warns that the entries have "a wildcard before the rest of the command". He wants the convenience without approving options he never intended.

The entries are `Bash` allow rules, and a `*` before the subcommand also matches inserted options. Claude Code users have two fixes. One replaces that `*` with the exact value meant:

```text
Bash(git * main)   ->   Bash(git checkout main)
```

The other moves every `*` after the subcommand:

```text
Bash(git -C * status *)   ->   Bash(git status *)
```

He writes one rule per subcommand that he wants to allow. The edit belongs at the rule's source, whether that is a settings file or a flag value.